A help-desk administrator receives a ticket saying that a zipped plugin won't install and asking whether it left half-copied files behind. The pasted Claude Code output begins `Plugin archive integrity check failed`, shows an expected and an actual sha256 value, and includes `The archive was not installed.`

Nothing needs cleaning up. Claude Code refused the install, so nothing changed in the plugin cache. The plugin's entry in its marketplace, the catalog Claude Code installs from, uses an `archive` source with a `sha256` pin, a digest recorded by the author. The digest of the downloaded file doesn't match that pin.

There are three possible causes: the file at the URL changed after the author computed the pin, the author entered the wrong digest in the entry, or the URL serves a different file than the author pinned.